**Asking Claude for the day's first three tasks**

To learn what's urgent, what's due, who is waiting and which three things come first, all in less than a page, a Claude Cowork user can send the text below. Its last sentence tells Claude that an evening wrap will follow through `/update`, the end-of-day skill.

```
Run my morning briefing. Tell me what's on fire, what's due, who's waiting on me, and the three things I should do first. Keep it under a page. Tonight I'll ask you to run /update and you'll write the wrap: what got done, what slipped, and what tomorrow opens with.
```

This is the suggested morning briefing prompt in Claude Academy's "Daily bookends."